`BetaMessageParam` and `BetaToolResultBlockParam` are types in the Claude Python SDK's `anthropic.types.beta` module. In a manual loop over the beta browser toolset, the first annotates the conversation history and the second annotates the results that answer a turn's browser calls.

```python
from anthropic.types.beta import BetaMessageParam, BetaToolResultBlockParam

messages: list[BetaMessageParam] = [{"role": "user", "content": "Open example.com"}]
results: list[BetaToolResultBlockParam] = []
```

The TypeScript SDK equivalents are `Anthropic.Beta.BetaMessageParam` and `Anthropic.Beta.BetaToolResultBlockParam`, joined by `Anthropic.Beta.BetaToolUseBlock` for the calls themselves.